Launch is set for Monday, and Adaeze, operations lead at a regional furniture retailer, wants to confirm that nothing will block the company's first ChatGPT Ads campaign. She also doesn't want a checkup to alter settings that a colleague spent a week configuring.

The ads-readiness-audit skill fits this. It belongs to the OpenAI Ads Optimizer plugin by Automations.app, listed in the Claude marketplace. The skill assesses four things for ChatGPT Ads: eligibility, setup, billing readiness and campaign launch dependencies. It does so without account changes, so the colleague's configuration stays as it is and any fixes remain Adaeze's team's to make. The plugin's 19 skills are independent and educational, and it is not affiliated with or endorsed by OpenAI.